**Haiku 5.5 in Claude Code over Bedrock's Invoke API: what do I pass?**

Pass its Anthropic model ID with the `--model` flag when you start Claude Code:

```bash
claude --model claude-haiku-5-5
```

Two conditions come with this. It applies to Claude Code running on the Amazon Bedrock Invoke API, and it needs Claude Code v2.1.293 or later. Notice that `claude-haiku-5-5` is the Anthropic form of the ID, with no region prefix, unlike Bedrock-style IDs such as `us.anthropic.claude-haiku-4-5-20251001-v1:0`. Because `--model` selects the primary model, background tasks such as session title generation follow that selection as well.